**`display: "updates"` in the Claude API**

`display: "updates"` is a thinking setting that returns the text of progress updates, the short notes that supported models such as `claude-opus-5-6` write before tool calls. It requires the `thinking-display-updates-2026-08-18` beta. When both are present, every `thinking` block that has text is a progress update. If the beta is missing, the request fails with a 400 `invalid_request_error`, the same error that an unknown `display` value returns.